# Decision guide: where does a Claude Code instruction go?

Claude Code reads instructions from CLAUDE.md, a guidance file that can live in four locations: managed policy, user, project and local. Claude loads all four together at launch. They stack, and nothing is dropped, so the choice of location decides who is affected by an instruction. Work through these questions in order.

**1. Must the rule never be broken?** Then CLAUDE.md is the wrong tool. Claude follows a rule written there only most of the time, so something like "never push to main" goes in a pre-tool-use hook, code that runs before an action and can block it. The remaining questions apply to softer conventions.

**2. Is it policy for the whole organization?** Use the managed policy file. The organization's platform team controls this org-level file, and a user cannot exclude it, so its policy is always in play.

**3. Is it a personal preference that holds everywhere you work?** Use the user file, which follows you across every project on your machine.

**4. Should the whole team share it?** Use the project file, which is checked into the repo.

**5. Is it a note for you alone, about this one repository?** Use the local file, which git ignores. Architectural decisions that Claude should hold in mind while you refactor on your own branch fit here, because in the project file they would affect your teammates too.

| Location | Audience | Scope |
|---|---|---|
| Managed policy | The organization | Cannot be excluded |
| User | You | Every project on your machine |
| Project | Your team | The repo, checked in |
| Local | You | One repository, ignored by git |